A conference speaker preparing a keynote on AI and programming wants a vivid comparison her audience of gamers-turned-developers will recognize, and she needs to credit it correctly.

One comes from Cognition, maker of the AI software engineer Devin. In a Q&A with Anthropic, CEO Scott Wu quoted a line he said he has always loved from co-founder Walden Yan: "for so long we've all been living in survival mode of Minecraft, and pretty soon we're going to be in creative mode." Wu brought it up while explaining that more people will get to build software of their own.

Wu then added his own view that it feels like "the golden age of software engineering." For the slide, the Minecraft comparison belongs to Yan, as relayed by Wu, while the golden-age remark is Wu's.